**Q: What is a Clinical Trial Forecast agent supposed to do when it can't find a fact it needs but thinks it remembers the answer?**

It is supposed to report the gap. The Clinical Trial Forecast skill in Anthropic's anthropics/life-sciences repository tells its sub-agents: "Never fill a gap from memory as if it came from a source". The sub-agent instead says what is missing in the `gaps` field. When a specific paper would settle the question, the sub-agent also says so in `paper_requests`, listing that paper there.